An IT lead at a 60-person architecture firm keeps emailing staff a block of text to paste into Claude whenever they draft a project proposal. Half the office uses an outdated version.

Organization-provisioned skills fit this problem. A skill is a directory of instructions, scripts, and resources that Claude loads when a request matches it, and on a Claude Team or Enterprise plan an Owner can deploy skills organization-wide. If the IT lead isn't an Owner, she needs someone with that role to do it.

For skills to work on these plans, **Cloud code execution and file creation** and the switch for plugins and skills must both be on under **Policy** in **Organization settings**. On Enterprise, a member with custom roles needs at least one role that includes **Code execution and file creation**. Members can't remove a skill that the organization requires or manages.